**Is there a way to look up flights and hotels without leaving Claude? I'd want current prices, not estimates.**

Yes, the Expedia plugin in the Claude marketplace does this. It is a travel-planning plugin that searches flights and hotels from inside Claude, and according to its listing, it returns real-time prices and availability for both. The listing sums it up as "Plan travel: search flights and hotels with real-time prices and maps."

One condition applies. The Expedia plugin is currently available for travelers in the US, so check that this describes you before you plan a trip around it.